A solutions engineer has written a new quickstart for the anthropics/claude-quickstarts repository, and it creates a Managed Agent when someone runs it. She wants the people who look after the repository to be able to tell that her project is actually being used.

CLAUDE.md, the repository's development guide, makes this a requirement: each Managed Agent that a quickstart creates must carry a tag in the field `metadata.anthropic_cookbook`. Its value is `claude-quickstarts/<quickstart-directory>`, with the placeholder replaced by the name of the quickstart's directory. For the `chat-sdk` directory, the value is `claude-quickstarts/chat-sdk`.

She can set the tag in one of three places: in `agent.yaml`, in the `ant apply` frontmatter, or in the `agents.create` call. The maintainers give the reason directly: "This is how we see which quickstarts people run."